Starting over with a fresh endpoint is not possible after a key deletion. If the default workspace's customer-managed encryption key has encrypted values of your endpoints and you delete it in your key management service (KMS), you lose the ability to create another endpoint. The delivery failures and the failing requests under `/v1/organizations/webhooks` are then permanent as well. Keep this in mind before removing a key when your organization uses organization webhooks, the beta Claude API feature that sends events about your organization to a URL.